The organization default model on Claude Enterprise plans is a starting point and does not lock anyone in. Users can choose another model for any conversation, and by default Claude remembers each user's last selection and opens their next conversation on it. Suppose the default is Claude Sonnet 4.6 and a member switches a conversation to Claude Opus 4.7: their later conversations start on Opus 4.7. When an admin updates the default again, the new default replaces that selection.